**Code review: a Python script bundled in an Agent Skill**

This review covers a helper script submitted for an Agent Skill, a bundle of instructions (`SKILL.md`) and files that Claude loads when relevant. The instructions refer to it as `scripts\helper.py`.

```python
TIMEOUT = 47
RETRIES = 5

def process_file(path):
    return open(path).read()
```

**Comment 1: the function defers its failures.** A missing or unreadable file makes the script fail, and Claude is left to work out what to do. Skill scripts should follow the rule "solve, don't defer" and deal with error conditions themselves. Suggested replacement:

```python
def process_file(path):
    """Process a file, creating it if it doesn't exist."""
    try:
        with open(path) as f:
            return f.read()
    except FileNotFoundError:
        print(f"File {path} not found, creating default")
        with open(path, "w") as f:
            f.write("")
        return ""
    except PermissionError:
        print(f"Cannot access {path}, using default")
        return ""
```

**Comment 2: the constants have no rationale.** Nothing explains 47 or 5. Such magic numbers are called "voodoo constants" (Ousterhout's law). If the author cannot say which value is right, Claude has no basis for determining it. Justify each setting:

```python
# HTTP requests typically complete within 30 seconds
# Longer timeout accounts for slow connections
REQUEST_TIMEOUT = 30

# Three retries balances reliability versus speed
# Most intermittent failures resolve by the second retry
MAX_RETRIES = 3
```

**Comment 3: the path uses a backslash.** Change `scripts\helper.py` to `scripts/helper.py`. Forward slashes are the rule for Skill paths even when the author works on Windows, since Unix-style paths function on every platform and Windows-style paths produce errors on Unix systems.